After a configuration change made his support agent slower and less reliable, a platform manager asked whether he would have to rebuild it from nothing. According to Anthropic's Zero Trust for AI agents guide, a captured behavioral baseline, meaning a record of what "normal" looks like for the agent, gives him a recovery point. When a configuration change degrades performance or a malicious actor compromises the agentic service, the agent can be restored to a known good state rather than rebuilt from scratch. The guide names a second purpose as well. The baseline supplies a behavioral attribute for ABAC-based access control, so that requests falling outside the agent's established patterns can be flagged or restricted.